On her first day, Ana clones her team's repository and opens Claude Code. Colleagues say the project turns on a formatting plugin for everyone, and she can see the entry in the committed `.claude/settings.json`, but the plugin is missing from her session.

This is the default behavior. A Claude Code plugin enabled only in the project's `.claude/settings.json` doesn't load at session start until it is installed on the machine. Ana can confirm by opening `/plugin` and checking the **Errors** tab. If the marketplace that lists the plugin was on her machine when the session started, the tab shows a line ending in `isn't installed here`.

She installs from a shell in the project, using the plugin's key in `enabledPlugins`, then runs `/reload-plugins` or starts a new session:

```shell
claude plugin install <name>@<marketplace> --scope project
```

Some plugins, such as those in a seed directory, need no install.